**Spam and not-spam in the same test set**

A Claude-powered filter is tested on messages that are spam and messages that are not. The spam examples are the positives and the rest are the negatives. Since both kinds are present, the eval should not rest on one accuracy number. The recommended scoring for any set with this mix is precision, recall and specificity, the group called confusion-matrix metrics.